The Endform plugin, listed in the Claude marketplace, lets an agent act on the problems it finds in a Playwright suite run on Endform. After locating failing, flaky, or slow tests, the agent can fix them or quarantine them, that is, set them apart from the rest of the suite. The listing names one further option: the agent can verify user flows in a remote browser.